**New to this SDK. I load the Zoom Virtual Agent script and call `open()` on the very next line. That should be fine once the script tag is in, shouldn't it?**

No, loading the script is only the first of four steps. The Zoom plugin's Virtual Agent 5-Minute Runbook, found in the `partner-built` folder of Anthropic's anthropics/knowledge-work-plugins repository, gives this lifecycle order:

1. Load the SDK script.
2. Wait for `zoomCampaignSdk:ready` or `waitForReady()`.
3. Register event handlers.
4. Call `open()` / `show()` only after readiness.

Your code skips steps two and three. Either of the two readiness mechanisms satisfies the wait, and the event handlers are registered after that wait and before `open()` or `show()` is called.